Enterprise Admin Console setup of Claude Models on Google Cloud (Anthropic managed) for Claude Desktop on 3P starts with three preparations. First, update every device to Claude Desktop 19.9903.0 or later, or to 19.28495.1 or later if users will authenticate with in-app Google sign-in. Second, allow in the firewall the hosts listed on the **Google Cloud (Anthropic managed)** tab under Inference provider hosts. Third, set up the authentication method and test the connection in the app, using a device that the console doesn't manage.